**Passing thinking blocks back unchanged**

Passing thinking blocks back unchanged is a rule for multi-turn conversations after migrating to current Claude models, including Claude 4.6 and later. A thinking block is the part of an assistant turn that holds the model's thinking. Each assistant turn goes onto the end of the history exactly as the Claude API returned it, with those blocks included. The companion rule is that history stays append-only: new turns are added, and existing ones are left as they are.